**Why some users don't see an updated managed project**

After an administrator rewrites a prepared project's instructions in Claude Desktop on third-party platforms (3P), some users may still have their own wording. Those users altered the name, description, or instructions of their copy, and an altered copy doesn't receive the administrator's change. A second surprise can come with cleanup, since copies stay with users even after the administrator deletes the project from the configuration. Both behaviors belong to entries in the `managedProjects` key, available in version 20.10192.0 or later.